**Claude 4.x and Haiku models in programmatic tool calling**

A model's family name does not tell a developer whether it can call tools from code. Programmatic tool calling, where Claude writes a script that invokes your tools inside a code execution container instead of making one model round trip per call, is limited to select models. Support has to be read version by version.

The feature is delivered through the Messages API wherever it is offered. There are four such places: the Claude API, Claude Platform on AWS, Claude Models on Google Cloud (Anthropic managed), and Microsoft Foundry (hosted on Anthropic). The set of supported models varies among them, but the variation involves only Claude Mythos models. The two groups described below have the same support everywhere.

*The 4.x generation.* Five Claude 4.x models qualify. Four belong to the Opus family: Claude Opus 4.8, Opus 4.7, Opus 4.6 and Opus 4.5. The fifth is Claude Sonnet 4.6, the only 4.x Sonnet model listed. Each of the five has the feature on all four platforms, so an application built on Claude Opus 4.6 keeps programmatic tool calling whether it runs on the Claude API or on Microsoft Foundry (hosted on Anthropic).

*The Haiku family.* One Haiku model is listed, Claude Haiku 5.5, and it too is supported on each of the four platforms. Claude Haiku 4.5 is a common point of confusion. Programmatic tool calling needs the code execution tool at version `code_execution_20260120` or later, and Claude Haiku 4.5 accepts those tool versions, yet it doesn't support programmatic tool calling. Accepting the tool version is therefore not evidence of support.